**Q: Writing a wrapper library around the Claude API. What different shapes can an item in the `tools` array have for client tools?**

Plan for three kinds of client tool entry in the top-level `tools` parameter.

User-defined tools are your own. They carry a `name`, a `description` and an `input_schema`.

Anthropic-schema tools, such as bash and text editor, are declared by a date-versioned `type`, and the fields they accept are specific to each tool.

Client toolsets cover computer use and browser use. A toolset is a single entry with no `name` that declares a fixed set of member tools.

Because of that last kind, your wrapper shouldn't treat `name` as mandatory on every entry.